**When Claude asks to open `file:///etc/hosts`**

A request like the following reaches your application unfiltered, since the Claude API does not screen the addresses Claude opens and has no way to refuse one on your behalf:

```json
{
  "type": "tool_use",
  "id": "toolu_01D7FLrfh4GYq7yT1ULFeyMV",
  "name": "navigate",
  "toolset_name": "browser",
  "input": { "url": "file:///etc/hosts" }
}
```

The right response is an error result, and the same goes for `data:`, `chrome:`, `javascript:`, or anything else that is neither `http` nor `https`. Identify the scheme by parsing the URL; comparing string prefixes is the method to avoid. This logic lives in your `navigate` handler for the browser use tool (`browser_toolset_20260801`).